The class `Anthropic.APIError` does not cover every failure of a streaming beta tool runner in the Claude TypeScript SDK. Two problems fall outside it: a connection that drops mid-stream, and tool-input JSON that the SDK cannot parse. Both call for sending the turn again on a new runner, limited by a cap on consecutive failures (`attempt` below). Errors that are instances of the class get rethrown.

```typescript
} catch (err) {
  if (err instanceof Anthropic.APIError || attempt >= 2) throw err;
  runner = client.beta.messages.toolRunner({ ...runner.params });
}
```